**`delivery_health.traces` on telemetry destinations**

`delivery_health.traces` is where `last_error`, `last_error_at` and `last_success_at` are read on a telemetry destination, since version 2.22.0 of the Anthropic Python SDK (2026-12-16). They previously sat directly under `delivery_health` in the beta resource. That release added telemetry destinations outside beta and gave the beta resource the same fields as the generally available API, with no beta value sent by default. The delete response carried `telemetry_destination_id` instead of `id`.

```python
traces = destination.delivery_health.traces
print(traces.last_error, traces.last_error_at, traces.last_success_at)
```